Real City Map Design for Minecraft, Pagespool's plugin for getting a real town as a Minecraft world, carries the Verified developer tier on the Claude marketplace. The marketplace explains the tier this way: "Verified plugins come from developers whose identity Anthropic has verified." The label therefore concerns the identity of the developer who made the plugin, which in this case is Pagespool.